**Workshop handout: what to bring to the Linked billing lab**

In this lab you connect a Claude organization to your OAuth app and confirm that it pays for your Claude API requests. The feature is Linked billing, in beta on the Claude API. Finish the four items below before you arrive, because the lab begins at the link flow.

**1. A configured app.** Your OAuth app needs three things: client authentication, an operator service account (the identity that your back end sends requests as) and a default workspace. Two out of three is not enough.

**2. A second organization.** You play both sides, so bring another Claude organization of your own as the test customer. With two organizations, you can look at both and see which one paid. The second one has to pay Anthropic directly, either through invoiced billing or with credit that can pay for these requests.

**3. Someone who can approve.** This test user must hold the Admin or Billing role in the second organization. The role alone doesn't let them link: your app isn't live yet, and until it is, only people on its **Test users** list can link it. Put the person's Claude email address on that list.

**4. Two values from the Claude Console.** Open your app's page and copy its client ID and redirect URI. The Linked billing samples contain a sample client ID and redirect URI, and you replace both with your own in every one of them, whether it uses an SDK, the CLI or cURL.

*Check yourself:* Dana is an Admin of your test organization, but her email address isn't on **Test users**. She can't link the app until you add it or the app goes live.